**Internal help-desk thread: "Workspace creation never completes"**

**Marcus (requester):** We use Claude Platform on AWS and have a Legacy Zero Data Retention (ZDR) arrangement. I'm creating a workspace for Enterprise Frontier Safeguards (EFS, the beta feature) and the Claude Console doesn't finish the job.

**Ines (platform team):** Let's confirm the prerequisites. There are three: you hold the Admin role in the Claude Console, the organization has access to EFS, and your IAM principal has the IAM permissions. How did you get into the Claude Console?

**Marcus:** From the **Claude Platform on AWS** service page in the AWS Console. I selected **Admin** and clicked **Sign in**. The other two are in place.

**Ines:** That gives you the Admin role. It also has to happen before you follow Claude Console links, since a link opens in whichever Anthropic organization your browser is signed in to. Did the bucket come before the workspace?

**Marcus:** Yes, and it passed **Test setup**. During creation I selected the **Enterprise Frontier Safeguards** card and chose the bucket under both storage settings.

**Ines:** Then your order is right. At this point you contact our Anthropic account team. The same applies when the card or the bucket can't be selected during creation.

**Marcus:** Could I convert one of our current workspaces in the meantime?

**Ines:** No. The Claude Console doesn't let you select that card for an existing workspace on **Legacy ZDR**, so it has to be a new one.

**Marcus:** What follows once the workspace exists?

**Ines:** If you want our own key, create and register it, then attach it on the workspace's Data retention page (https://platform.claude.com/data-controls/retention). After that, check the setup.